**Choosing between Claude Opus 5.6 and Claude Sonnet 5.6**

Anthropic released two models on the Claude Platform on December 21, 2026. They are offered in the same places but are aimed at different work and priced differently. Prices are per MTok, meaning per million tokens.

| | Claude Opus 5.6 | Claude Sonnet 5.6 |
|---|---|---|
| Model ID | `claude-opus-5-6` | `claude-sonnet-5-6` |
| Built for | Long-running agentic coding and knowledge work | Well-scoped coding, agent, and enterprise workloads |
| Input | $4 USD per MTok | $2 USD per MTok |
| Output | $20 USD per MTok | $10 USD per MTok |

*Start with the shape of the task.* A coding agent that works over a long stretch matches the purpose of Claude Opus 5.6. A coding or agent job with clear boundaries matches Claude Sonnet 5.6, whose input and output rates are each half of the Claude Opus 5.6 rates.

*The platform does not settle the choice.* Either model can be reached through the Claude API, Amazon Bedrock (`bedrock-runtime`), Claude Platform on AWS, Claude in Microsoft Foundry, and Claude Models on Google Cloud in both its Anthropic managed and Google managed forms.

*Look at data retention before picking Claude Opus 5.6.* That model requires 30-day data retention. The exception is an organization that is eligible to use it with zero data retention (ZDR). If your organization uses ZDR, or reaches Claude through a cloud platform, confirm that you meet this requirement.